**LSP servers in Claude Code plugins**

An LSP server, also called a language server, is a plugin component that gives Claude diagnostics and code navigation for one language in Claude Code. Before writing a configuration for one, check whether an official code intelligence plugin already covers the language. If it does, install that plugin instead. If none does, declare the server yourself in a file named `.lsp.json`, saved at the root of your plugin.